**`computer` and `browser` differ on HIPAA**

Computer use (the `computer` toolset or tool) and browser use (the `browser` toolset) are client-side tools in the Claude Messages API, and each is eligible for zero data retention (Legacy ZDR and the beta Enterprise Frontier Safeguards ZDR). With computer use, screenshots and files are captured and stored in your environment rather than by Anthropic, and the tool is HIPAA eligible. Browser use is not covered under HIPAA readiness, and requests that include it are not blocked by the API.